Two models were tested at one effort level apiece and two at three levels apiece, for eight settings in total. Claude Sonnet 5.5 ran only at `high` and Claude Opus 5.5 only at `medium`, while Claude Fable 5.1 and pre-release Claude Fable 5.2 each covered `low`, `medium`, and `high`. All used adaptive thinking on the Messages API, tried each task once, and were run 3 times, and the three released models kept their production safety classifiers enabled. This was the design of Anthropic's DeepResearch Bench II research measurement dated November 3, 2026.